**Branching on the result `subtype` in the Claude Agent SDK**

`subtype` on the Agent SDK's result message is the main field to branch on when the loop ends, in Python and TypeScript. `success` with `is_error` true means that `result` holds error text, which can be empty. Plain `success` means `result` holds the final output. `error_max_turns` reports the turn limit, `error_max_budget_usd` reports the budget limit, and other values go to a default branch. In Python, with `message` being a `ResultMessage`:

```python
if message.subtype == "success" and message.is_error:
    print(f"Error: {message.result}")
elif message.subtype == "success":
    print(f"Done: {message.result}")
elif message.subtype == "error_max_turns":
    print(f"Hit turn limit. Resume session {message.session_id} to continue.")
elif message.subtype == "error_max_budget_usd":
    print("Hit budget limit.")
else:
    print(f"Stopped: {message.subtype}")
```